**Coming from a scheduler with a seconds field. Does the Claude Managed Agents cron accept one, and where does the time zone go?**

There's no seconds-level scheduling. For scheduled deployments in Claude Managed Agents (beta), the minute is the finest granularity supported, and expressions follow standard POSIX cron: `minute hour day-of-month month day-of-week`.

Timing lives in the `schedule` object, which carries the cron `expression` and, as a separate value, the `timezone`:

```python
schedule={
    "type": "cron",
    "expression": "0 20 * * 5",
    "timezone": "America/New_York",
},
```

That snippet is from a Python SDK call. In the C# and Go SDKs the names are capitalized: `Schedule`, `Expression` and `Timezone`.